**Our connection dropped before a reply arrived, so we resent the turn with the same `previous_message_id`. Now it says `thread_already_continued`. We never saw a response, so how can that be?**

The API has already used that `id` for a continuation, whether or not your client received the result. In message threads, the Claude API beta behind the `message-threads-2026-08-12` header, each response `id` is good for exactly one continue request, and a second one returns a 400 with `thread_already_continued`.

The normal fix is to continue from the thread's latest response `id`. You don't have that `id`, because the response was lost, so replay instead: send the full conversation in a new create request with `"thread": {"type": "create"}` along with `system` and `tools`.